It is tempting to open a message list with a system-role entry that describes how the assistant should act. The Claude API does not permit that: position zero of `messages` cannot be a `{"role": "system", ...}` entry. Instructions meant to apply before the user's first question are passed separately, through the request's top-level `system` parameter. This Anthropic Python SDK call asks for Python examples that way and leaves the user's question first in the list.

```python
client.messages.create(
    model="claude-opus-5-6",
    max_tokens=16000,
    system="You are a helpful coding assistant. Always provide examples in Python.",
    messages=[{"role": "user", "content": "How do I read a JSON file?"}],
)
```